**`granted-from` and `granted-to` (Zoom Revenue Accelerator API)**

`/zra/team/{teamId}/access/granted-from` and `/zra/team/{teamId}/access/granted-to` are the two paths for additional team access in the Zoom Revenue Accelerator API, one per direction. On `granted-from`, POST grants additional access to the current team (`AddSharedFromTeams`) and DELETE removes it (`DeleteSharedFromTeams`). On `granted-to`, POST grants additional access to target teams (`AddSharedToTeams`) and DELETE removes it (`DeleteSharedToTeams`). The partner-built Zoom plugin in anthropics/knowledge-work-plugins lists all four under the Teams tag.